**Pointing a Claude Tag credential at an Anthropic host**

Including one of Anthropic's own hosts in a Bundle credential gets the request rejected, because certain hosts are off limits to every credential. The check in the Claude Tag API (beta, Claude Enterprise organizations only) applies to `allowed_hosts` and to `auth.token_endpoint`, and fails with `400`:

```text
{allowed_hosts or auth.token_endpoint}: includes a host that no credential may reach
```

Removing the host is the fix for this error, whose code is `credential_host_not_allowed`.